# Questions and answers: extending the agent-sdk-workshop tool library

**How many tools does Anthropic's agent-sdk-workshop provide, and where are they?**
There are 19, and they live in the shared Python library at `02-breakouts/_shared/tool_library.py`.

**What do I do when none of them offers the capability I want?**
Write a new tool in that same file, either in the category that fits or in a new block.

**What will I see when I open the file?**
Each tool category forms a block. The functions decorated with the Agent SDK's `@tool` come first, and a `create_sdk_mcp_server()` call comes after them to group those functions into a server. Every category also has an entry in `TOOL_CATALOG`, which sits at the bottom of the file.

**What does a `TOOL_CATALOG` entry contain?**
The key is the category name. The value is a tuple with two members, the category's server and a list of full tool names:

```python
"notifications": (
    notifications_server,
    ["mcp__notifications__send_slack_message"],
),
```

In this entry, `notifications_server` is the value returned by that category's `create_sdk_mcp_server()` call.

**What is the whole procedure for adding a tool?**
It has four steps:

1. Open `tool_library.py`.
2. Write an async function decorated with `@tool`.
3. Register the function with a category's server and in `TOOL_CATALOG`.
4. List the category in the `config.py` of the breakout that will use it.

**Which files does that touch?**
The first three steps happen in the shared library. Only the last one moves to a different file, the breakout's `config.py`.